**`response.usage`: written, read and uncached tokens**

`response.usage` is where a Claude API response reports prompt caching activity. `cache_creation_input_tokens` counts tokens written to the cache, billed at roughly 1.25x cost. `cache_read_input_tokens` counts tokens served from the cache, at a reduced price that differs from model to model. `input_tokens` counts the uncached tokens, billed at full cost. With `response` returned by the TypeScript SDK's `client.messages.create`:

```typescript
console.log(response.usage.cache_creation_input_tokens); // written to cache
console.log(response.usage.cache_read_input_tokens);     // served from cache
console.log(response.usage.input_tokens);                // uncached
```